**`bill_to`: what do the values mean?**

In the beta Linked billing feature of Claude Platform OAuth, `bill_to` sits inside the `billing_policy` body field and picks the payer for one Claude API request:

```json
"billing_policy": {"bill_to": "user_profile"}
```

That charges the linked customer, whose user profile is named in the `anthropic-user-profile-id` header.

```json
"billing_policy": {"bill_to": "self"}
```

That charges you, the developer. Your operator service account can use different values on different requests for the same customer, so you might cover an onboarding demo with `self` and bill daily work with `user_profile`. The split isn't available if Anthropic has limited your organization to billing customers, since you then can't pay yourself. Send the beta header value `user-profiles-billing-2026-10-01` with either form.